"AI Fluency: Framework & Foundations", a Claude Academy course, requires learners to have access to a language model. The reason is that practice runs throughout the course, and learners apply what they are learning by working directly with the model. The examples feature Claude, Anthropic's AI assistant, although any language model the learner prefers will do.